**The agent was stopped from running something**

Midway through a build, a freelance web developer named Amara notices that her coding agent tried a shell command and was refused with "Command blocked by security hook". She assumes something broke. She is using the Autonomous Coding Agent Demo from Anthropic's claude-quickstarts repository.

Nothing has failed. The message means the agent tried to run a command that is not in the allowlist, the set of bash commands the demo permits, such as `npm`, `node` and `git`. The demo's README describes the block as the security system working as intended. The allowlist is one of three layers, alongside an OS-level sandbox and file operations restricted to the project directory.

If Amara's project does need the blocked command, she can open `security.py` and add it to `ALLOWED_COMMANDS`.